**"Retrieval Augmented Generation with Claude"**

"Retrieval Augmented Generation with Claude" is a Claude Cookbooks guide on enhancing Claude with domain-specific knowledge through retrieval-augmented generation (RAG). It demonstrates how to build a RAG system from scratch, how to optimize its performance, and how to create an evaluation suite. According to the README of the `capabilities` directory in anthropics/claude-cookbooks, readers learn how techniques like summary indexing and re-ranking can significantly improve precision, recall, and overall accuracy in question-answering tasks.